**Q: The old `cma-mcp` HTTP server listened on every interface. How do I serve the new claude-quickstarts version from something other than localhost?**

The default changed when the Managed Agents MCP server moved to anthropics/claude-quickstarts. Its HTTP server now binds `127.0.0.1` unless you configure it otherwise, whereas the old version in claude-cookbooks listened on every interface.

Serving it from another address takes two settings. Set `HOST` to the address you want, and list the public hostname in `ALLOWED_HOSTS`. The second setting matters because the server checks the `Host` header of incoming requests: a request carrying any other `Host` header is refused. Make sure the hostname that clients use is the one you listed.